Priya sells data software to hospitals and has six customer calls next week. On Friday afternoon she wants one document that tells her who she is meeting and what is known about each company, without researching every account by hand.

The Common Room plugin, a partner-built plugin in Anthropic's knowledge-work-plugins GitHub repository, has a command for this. The file is `commands/weekly-brief.md`, and its description reads:

```
description: Generate a weekly prep briefing from your calendar and Common Room
```

The command draws on two inputs. Priya's calendar supplies the meetings, and Common Room supplies the research on accounts and attendees. The plugin connects Claude to Common Room's MCP server, and its README says that every output is grounded in real Common Room signal data. Running weekly-brief gives Priya a prep briefing for the week ahead.